**Q: We've been on `web_search_20250305` and `web_fetch_20250910` for a while. Are those obsolete now, and what would upgrading get us?**

They aren't obsolete. On the Claude API, the web search and web fetch server tools have capability-keyed versions: old and new are both current, and you choose according to whether you need the added capability.

- `web_search_20260209` and `web_fetch_20260209` add dynamic content filtering over their predecessors.
- `web_fetch_20260309` adds a cache-bypass option.
- `web_search_20260318` and `web_fetch_20260318` add response-inclusion control.

If none of those matter to your application, you can stay where you are. None of these versions needs a beta header. Before changing the `type` string, check that your model supports the version, since support varies by tool version.